An expired Sentry access token does not by itself require anyone to step in when the Sentry triage Managed Agents quickstart runs. Ahead of each session's connection, Anthropic resolves the stored credential again and, on finding the access token expired, exchanges the refresh token at the token endpoint that the credential records. The user stays out of it only while that exchange keeps succeeding. Both tokens are held in the quickstart's Sentry MCP vault credential.